**My IDE offers two imports for `ModelListPage` in the Claude Java SDK. I'm listing models with a beta header on API version `2026-10-21`. Which do I pick?**

Choose the one in `com.anthropic.models.beta.models`, and take `ModelListParams` from that package too. Beta headers for Models calls are now sent through `client.beta().models()`, whose methods work with the beta package's classes:

```java
import com.anthropic.models.beta.models.ModelListPage;
import com.anthropic.models.beta.models.ModelListParams;

ModelListPage page = client.beta().models().list(ModelListParams.builder()
    .addBeta(beta)
    .build());
```

The other package, `com.anthropic.models.models`, serves the non-beta `client.models()`. Its `ModelListParams` and `ModelRetrieveParams` no longer have `betas()`, and their builders have lost both `betas` and `addBeta`. One more type changes with the move: the beta methods return `BetaModelInfo` in place of `ModelInfo`.